**One of our presses barely ever fails, yet it tops the list for lost minutes. How does the Claude for Manufacturing plugin read that?**

The bad actor mode of the plugin's breakdown-diagnosis skill ranks every asset both by total downtime minutes and by failure frequency, and your press fits the pattern of high minutes with low frequency. The skill interprets that combination as one or two catastrophic failures.

By the skill's reading, the pattern points at one of three things: a major component, a rebuild, or a spare that should be on the shelf.